The founder of a small translation company builds her product on the Claude API, and one afternoon she wonders whether she could ever find out if a person at Anthropic had looked at the text her app sent. Anthropic announced in its claude.com changelog that a feature called Access Transparency is now available for this purpose. It records an event when Anthropic personnel read an organization's retained Claude Messages API and Claude Code content, meaning content from those two products that is still being kept.

The feature has to be requested, and only eligible organizations can request it. The founder therefore contacts her Anthropic account representative, who can set up the request. If her company is eligible and obtains the feature, each such read by Anthropic staff is recorded as an event for her organization.